The agent object in Claude Managed Agents (beta) carries three settings: the model, the system prompt and the tools. A session does not bring an agent into being. It refers to one that already exists, so the agent is created ahead of the first session. In the Anthropic Java SDK the creating call is `client.beta().agents().create()`, and the session later receives the agent, for example as `.agent(agent.id())`. One exception applies to the settings: a session can override them for itself alone through the `agent_with_overrides` form of `agent`.